**Refused `$.prompt.submit` versus refused `$.command.run`**

`$.prompt.submit` and `$.command.run` report refusals differently in the Claude Code mods API. A refused `$.prompt.submit` resolves with `{ drop: '<reason>' }` and queues no prompt. A refused `$.command.run` rejects with an error whose message ends with the reason. After the user stops a turn, that reason is `the session was stopped and nobody has sent input since`. For a call that rejects, the mod catches the error and tests its message, as this JavaScript does with the caught `error`:

```javascript
const isRefused = String(error?.message ?? error)
  .includes('the session was stopped and nobody has sent input since')
```